`/build-zoom-meeting-app`, the Zoom plugin skill that guides Claude through building or embedding a Zoom meeting flow, ends its five-step workflow with a condition: "Add webhooks or RTMS only when the use case explicitly needs them." Zoom webhooks and RTMS both appear among the skill's primary references, as `webhooks` and `rtms`, but they are not part of a meeting build by default. The plugin is partner-built and kept in anthropics/knowledge-work-plugins on GitHub.